# Glossary: five terms for authors of Agent Skills with scripts

An Agent Skill is a folder holding a `SKILL.md` instruction file, optionally accompanied by reference files and executable scripts. The terms below describe how Claude runs such a folder and how authors make risky work safer.

**Code execution environment.** The place where Skills run. It offers Claude access to a filesystem, bash commands, and the ability to execute code. Claude finds its way through a Skill's folder as it would through any other directory tree.

**Progressive disclosure.** The loading model that the filesystem makes possible. At startup, the system prompt receives just two values per Skill: the `name` and `description` from the YAML frontmatter. `SKILL.md` and every other file stay on disk until a task calls for them, and Claude then opens them with bash Read tools.

**Context penalty.** The tokens a file occupies once it enters the context window. An unread reference file, dataset, or document carries none, whatever its size. A utility script executed through bash contributes only its output. For this reason, authors can bundle complete API docs, extensive examples, and large datasets.

**Plan-validate-execute.** A pattern for producing verifiable intermediate outputs. Claude records its intended work in a structured plan file, a script checks that file, and execution follows. It suits batch operations, destructive changes, complex validation rules, and high-stakes operations.

**Reversible, machine-verifiable planning.** Two properties of that pattern. Planning is reversible because Claude can rewrite the plan repeatedly while the original files remain untouched. It is machine-verifiable because a script, applied before any change lands, gives an objective check of the plan.